**Design note: what two demo tools ask of an MCP SDK under SEP-2106**

SEP-2106, created 2026-01-06 and since marked Final, let Model Context Protocol (MCP) tools use more of JSON Schema 2020-12. Two of the demo tools written for the `everything` server exercise opposite ends of a tool call.

On the way in, `find-by-id-or-name` accepts `id` or `name`. It exists to show flexible input patterns. The earlier `inputSchema`, the schema for a tool's arguments, allowed only `type`, `properties` and `required`.

On the way out, `get-weather-forecast` reproduces the example that motivated the proposal, a list of hourly forecasts. Its `outputSchema`, the schema for the result, is `z.array(HourlyForecastSchema)`, so the root type is an array. Its `structuredContent`, the structured result, is the array `[{hour, temp, conditions}, ...]` itself.

That second tool cannot be represented by the old type for `structuredContent`, `{ [key: string]: unknown }`, which describes an object with string keys. The implementation guidance therefore has SDKs change their `structuredContent` types to accept any valid JSON value. In TypeScript the new type is `unknown`, which breaks source code that reads properties without a narrowing guard, although the wire format is backward compatible. The guidance also has SDKs update their JSON Schema definitions to match the loosened `inputSchema`, `outputSchema` and `structuredContent` types.

Older clients remain a constraint on servers. An array or primitive in `structuredContent` must be accompanied by a `TextContent` block with the serialized JSON, which those clients can fall back to. For requirements beyond the design as accepted, the current MCP specification is authoritative.